Seeing the project in a read just before deleting it is what gives a later 404 its meaning. For a project in claude.ai's new projects experience (one ongoing conversation coordinated by Claude), a 404 that follows such a read, for instance through List projects, usually means the project is gone. Any other 404 settles nothing, and neither does a 403. A response containing the project means the deletion has not happened yet. These readings apply to Get project details, the Compliance API endpoint that Claude Enterprise organizations call after a delete that did not return 200.